Some advertised products use up ad spend and produce no conversions. A user working in Claude can identify such products across Meta Ads catalog ads, Microsoft Ads and Google Ads and receive proposed fixes, none of which runs until the user gives approval. The Windsor.ai for Shopping Feeds plugin provides this through the following command:

```
/wasted-product-spend
```